Noor uses a minimal Linux install on her laptop, and the MCP Inspector warns her at launch that her credentials sit in an unencrypted file. She assumes that getting rid of it means copying each token somewhere safer by hand. The better route is to give the Inspector an OS keychain, which it prefers over its plaintext file fallback, `~/.mcp-inspector/secrets.json`.

She has two ways to do that. She can install libsecret and run a Secret Service, for example `gnome-keyring`, or she can run the Inspector inside a desktop session. On the next start the MCP Inspector selects the keychain, moves the file's secrets into it and deletes the file. A value already in the keychain wins over the file's value. The file is deleted only once every entry is accounted for, and a file that can't be decrypted is left in place.